**Questions about `exhausted` errors on the primary thread**

These answers cover Claude Managed Agents, a beta feature (header `managed-agents-2026-04-01`), in sessions with async tools, where the agent's scripts make the tool calls. An `exhausted` error is a `session.error` event whose `retry_status` has the type `exhausted`. A stop halts the turn, and after most stops the scripts stay open.

**At which stop does my next message end scripts?**
On the primary thread, only at an `exhausted` error from outside a model request. The message must arrive before the thread goes idle, and a script that waits only on you stays open.

**Does that error occur only in the middle of a turn?**
No. It can also come while the server starts to run any thread again, for example right after your answer or message. The message rule above doesn't apply then.

**Can a script that waits on me be ended in that case?**
Yes. Suppose the error comes after you answer the last waiting call, or after the server resumes its work on a `running` thread, and the thread idles with `retries_exhausted`. When the thread next runs, the server ends all of its open scripts, and those that wait on you aren't spared.

**How is `model_request_failed_error` treated?**
Its two documented causes are stops on the primary thread, since both are `exhausted` errors from a model request. Your next message leaves scripts open.

**What if the Messages API can't accept an image, a document, a URL or a file?**
On the primary thread, that `exhausted` error is a stop. A subagent's thread is handled differently: the server ends its scripts and closes their calls.